**For a dashboard, I want the history of one member's asks for a higher spend limit in Claude Enterprise, only the resolved ones. What filters exist, and how is it sorted?**

Call `GET /v1/organizations/spend_limit_increase_requests` from the Spend Limits API. It returns increase requests, which members create by clicking **Request more usage** in claude.ai, with the most recent first. Two filters apply: `status[]` (`pending`, `approved`, `denied`) and `actor_ids[]`. List parameters repeat the bracketed name per value:

```text
status[]=approved&status[]=denied&actor_ids[]=user_01AbCdEfGh
```

Your history will have one gap: the list leaves out any request whose requester is no longer a member of the organization. Use an Enterprise Admin API key with `read:spend_limits`. The API is for Claude Enterprise organizations only.